"Do I have to use some special command, or can I just ask?" A junior equity researcher wants to know which rivals a grocery chain faces, and he is unsure how to phrase the request so that Claude follows the right method.

Ordinary wording is enough for the competitive-analysis skill in Anthropic's anthropics/financial-services repository. Its description says to use it when a user asks for a competitive landscape, competitor analysis, peer comparison, market positioning assessment, strategic review or investment memo deck. It also triggers on phrases such as "who are the competitors to X", "benchmark X against peers" and "build a market map", and on any request to systematically evaluate competitive dynamics across an industry. The researcher can put the chain's name in place of X and ask who its competitors are.